**The `sub` claim in a Claude Tag identity token**

The `sub` claim is the subject of the signed JSON Web Token (JWT) that Claude Tag presents to systems connected through Federated agent access. It names your organization and the agent making the request, in this form:

```
wimse://identity.anthropic.com/org/<organization ID>/agent/<agent ID>
```

With made-up IDs, it reads:

```
wimse://identity.anthropic.com/org/org_01Hx7rQkPzT9sN3mVbJw2eYd/agent/cagt_01Mz4kVnXr8TqWb2pLsJ7hYe
```

Two other claims repeat its parts: `tenant` holds the value of the `org/` segment, and `agent_id` holds the value of the `agent/` segment.